**I was browsing the anthropics/oncall-kit repo and opened INC-2023.md, a thread about a runner outage. That's made-up test data and not a real incident, right?**

Correct. The file sits in the repository's test-fixture corpus of incident threads, at `test-fixtures/corpus/threads/INC-2023.md`, and its heading is marked "FICTIONAL — test fixture". It traces one on-call incident dated 2026-05-21 from start to finish. An alerts bot reports `runner-capacity` firing at 02:24, and a responder named Dan Kovac picks it up. He looks at `runner.available` by pool and the autoscaler logs, runs the read-only command `kubectl get nodes | grep NotReady`, and compares node image and driver versions against the last known good. The root cause is a node pool exhausted during release week, and the fix is scaling the pool. At +28m, metrics are back to baseline and he resolves the incident.